A dental-supply distributor has a reorder agent that should no longer reach its catalogue tool. The developer drafts a cleanup script whose first line archives the vault holding the agent's access settings, on the assumption that open chats will lose the tool at once.

That line should come out. In self-hosted Claude Managed Agents, the stored item is a `wag` credential, which makes the server obtain an OAuth token for the agent through a workload authorization grant (a beta feature). If the credential or its vault is deleted or archived, running sessions go on calling the MCP server with another credential or with none.

Both stay in place. Access is stopped in four steps: remove the MCP server's entries and toolsets from the agent and its subagents, have the authorization server refuse them and revoke their tokens, restart the servers, and revoke other vault credentials for that MCP server at their issuer.